**Why does a Claude for Manufacturing live dashboard show two timestamps in its header?**

They measure different things. On a live dashboard, the plugin's artifact style guide replaces the single "Generated" line with two clocks: "Updated", which is when this version was published, and "data as of", which is how fresh the data underneath it is.

```html
<p class="meta">Fairview Plant · Updated Sep 1, 2026 04:12 · data as of Sep 1, 2026 03:52</p>
```

The two times differ, and the guide's reasoning is diagnostic. When a number looks stale, a reader needs both clocks to tell whether the fault lies with the run that publishes the dashboard or with the export that feeds it.